**The `command-channel-status` event (Zoom Video SDK for Web)**

`command-channel-status` fires when the connection state of the command channel, the in-session path for custom messages between participants, changes. Its `status` value is a boolean: true when connected, false when disconnected. If the event never fires, the Zoom plugin's command channel guide in Anthropic's knowledge-work-plugins repository gives one cause, namely that `getCommandClient()` was not called. The channel is activated only by an explicit call after join.

```javascript
await client.join(topic, jwt, userName);
const cmdClient = client.getCommandClient();
client.on('command-channel-status', (status) => { /* ... */ });
```